**My Claude Managed Agent pushes branches without trouble, so GitHub auth is clearly working. Doesn't the same token cover `create_pull_request`?**

It doesn't, because a setup that creates pull requests has two separate credentials, and a successful push tests only one of them.

The `authorization_token` on the `github_repository` resource is the repo clone token. It authenticates `git push`, which goes through Anthropic's git proxy. GitHub MCP tools such as `create_pull_request` authenticate differently, with a GitHub MCP OAuth credential stored in a vault that you attach to the session through `vault_ids`. In Python, both appear at session creation:

```python
session = client.beta.sessions.create(
    agent=agent.id,
    environment_id=env_id,
    vault_ids=[vault_id],  # GitHub MCP OAuth credential
    resources=[{
        "type": "github_repository",
        "url": "https://github.com/owner/repo",
        "authorization_token": os.environ["GITHUB_TOKEN"],  # repo clone token
    }],
)
```